**Does more get kept during the move?**

Diego maintains a screenplay-feedback tool whose Claude Platform workspace has long run on Legacy Zero Data Retention (ZDR). He is connecting the company's own bucket for the first time and has heard that data can land with Anthropic while a storage switch settles.

That warning is the general rule for customer-owned storage in Enterprise Frontier Safeguards (EFS, in beta): until the change takes effect, a workspace's Sealed Safety Data might go to Anthropic-managed storage. Diego's workspace is the exception. On Claude Platform, when an existing Legacy ZDR workspace gets its first bucket, Anthropic retains no more of that workspace's data than on Legacy ZDR until the change takes effect. All three conditions apply: Claude Platform, an existing workspace, and its first bucket. For traffic that he needs stored in the bucket, Diego still confirms new objects under `slab/` and waits 10 more minutes.